**I expected the extracted values to show up as text in Claude's reply that I'd have to parse. Where are they really, after a tool call on an image?**

They sit in the tool call itself. The Claude Cookbook's "Using vision with tools" recipe, written for the Anthropic Python SDK, first checks that `response.stop_reason` equals `"tool_use"`. It then searches `response.content` for the first `tool_use` block, falling back to the last block, and reads `.name` for the tool name and `.input` for the values:

```python
if response.stop_reason == "tool_use":
    last_content_block = next(
        (b for b in response.content if b.type == "tool_use"), response.content[-1]
    )
    if last_content_block.type == "tool_use":
        tool_name = last_content_block.name
        tool_inputs = last_content_block.input
        print(tool_inputs)
else:
    print("No tool was called. This shouldn't happen!")
```

The `else` branch covers the case where no tool was called.